Untagged spend can keep appearing in a Claude Enterprise organization even after it makes a cost code mandatory for chats and sessions. Usage from incognito chats, voice mode, Claude Mobile, Claude in Chrome, Claude for Office, the Claude API, Remote Control, background sessions, Cowork scheduled tasks, and earlier Claude Code versions can all pass without a value. The reason is that setting a tag to "Required" for chats and sessions asks users for a value but does not stop work that lacks one.